While writing a setup checklist for new hires, team lead Tomás reaches the part about Swift code intelligence in Claude Code. He wonders whether each engineer must download and install an extra server program alongside the compiler. The answer is no. The Swift LSP plugin for Claude Code relies on SourceKit-LSP, Apple's Swift language server, and SourceKit-LSP comes bundled with the Swift toolchain. Because it ships with the toolchain, it requires no separate installation beyond having Swift installed on the system. Tomás can leave the language server off his checklist as its own item. What each machine does need is Swift itself, which brings SourceKit-LSP along with it for the Swift LSP plugin to use.